An elevator-servicing firm runs the link between Claude and its inspection-log server on Kubernetes. The developer spots a capacity message from earlier in the day and isn't sure whether to act. With a Helm install of a Claude Enterprise MCP tunnel, pod readiness settles it:

```bash
kubectl -n mcp-tunnel get pods -l app.kubernetes.io/component=gateway
```

Every pod should show `2/2` under `READY`, and being Ready takes at least one connection. If the `at capacity` line in the `tunnel-client` log is an older one from a pod that shows `2/2`, the developer can skip capacity troubleshooting. Any other `at capacity` line leads to the case for a tunnel at capacity. A pod that stays below `2/2` is a separate problem, handled as a rollout that doesn't finish. An install with another name uses it instead of `mcp-tunnel`, and research preview tunnels need release 3.0.0 or later.